**Q: New to this. What does "visibility" actually involve in a Claude Enterprise deployment, and when do we turn it on?**

Visibility is the decision about what record you keep and how you read usage. Claude Academy's example company, Pluto, feeds the Compliance API into its existing security review, sends telemetry to its observability stack, and reads adoption group by group.

Turn it on before go-live. At Pluto the record is on before members are in, so a question from the regulated Payments & Trust function gets evidence instead of an escalation. The group-by-group adoption reads serve the other half of Pluto's objective by showing whether every business unit is on track for weekly active usage by the end of the quarter.